**Is there a way to run my paid social accounts from inside Claude, or would I only get advice to copy over by hand?**

There is a plugin for this in the Claude marketplace, listed as "Social Ads by OG: TikTok, LinkedIn, Meta, Snapchat, Pinterest & Reddit Ads". Its listing says it lets you create, manage and report on ads in Claude across six platforms: TikTok Ads, LinkedIn Ads, Meta Ads (meaning Facebook Ads and Instagram ads), Snapchat Ads, Pinterest Ads and Reddit Ads. The work happens on your live ad accounts, so it goes beyond suggestions that you would re-enter yourself.